The `openshell-policy/` demo in anthropics/claude-quickstarts can be tested on a machine with no API access and no OpenShell. Its unit tests put a stub in place of the `openshell` command and run the real script `../openshell/on-work.sh` against it. One test file depends on the host: `tests/test_real_prover.py` joins the run only if `openshell-prover` is on PATH. The venv with `agentpolicy` and the generated gRPC client, along with the test run itself, comes from the command pair `make dev && make test`.